**Which scopes Claude Code requests after an MCP `insufficient_scope` refusal**

After an MCP server rejects a tool call with HTTP 403 `insufficient_scope` and names a scope, you authenticate again from `/mcp`. Claude Code asks for the scope the server named unless your configuration says otherwise. Two per-server settings take over that choice: if you set `oauth.scopes` or `authServerMetadataUrl`, the request uses the scopes from that setting instead. When the scope the server wants is absent from `oauth.scopes`, you can add it there.